A public library's staff portal exports a year of checkouts as a CSV. The developer has been trimming it to a few hundred sample rows and pasting those into the message, so Claude's findings reflect only a slice.

The whole file can go into the sandbox of the Claude API's code execution tool. It takes three steps: upload through the Files API, reference the file with a `container_upload` content block in the user message, and include the tool in the request. In the Python SDK:

```python
from pathlib import Path
import anthropic

client = anthropic.Anthropic()
file_object = client.files.upload(file=Path("data.csv"))

response = client.messages.create(
    model="claude-opus-5-6",
    max_tokens=4096,
    messages=[
        {
            "role": "user",
            "content": [
                {"type": "text", "text": "Which genres peak in summer?"},
                {"type": "container_upload", "file_id": file_object.id},
            ],
        }
    ],
    tools=[{"type": "code_execution_20250825", "name": "code_execution"}],
)
```

The upload comes first because the block's `file_id` is the `id` that the upload returns.